The event stream in Claude Managed Agents carries every tool call of a session, meaning an individual agent run, back to the developer's application in real time. Because the calls arrive while Claude is working, the application can display them and users can watch the work as it happens. A Kanban board, for instance, can show Claude's tool calls during a website optimization task.